**I've always consolidated access policies to keep config small. Same approach for Anthropic federation rules on Azure?**

Go the other way here. For Microsoft Entra workloads calling the Claude API through Workload Identity Federation, create a separate federation rule for each managed identity instead of one rule authorizing several. The reason is revocation. Picture a summarizer service and a batch worker, each with its own managed identity. With two rules, each matching one identity's full object ID in `claims.oid`, you can disable the batch worker's rule and the summarizer keeps exchanging Entra tokens for Anthropic access tokens. If both depended on one shared rule, disabling it would cut off both services.